An interactive fiction app tags the last block of each player message for caching and saves every message locally just as it was sent. When a story has to be resent from the beginning after a long pause, dozens of those tags travel with it and the request is rejected.

The app relies on message threads, a beta of the Claude Messages API that uses the `message-threads-2026-08-12` header. Resending the whole conversation in a new create request, with `"thread": {"type": "create"}`, is called a replay. While a thread continues, `cache_control` breakpoints on earlier stored messages don't count toward the limit of 4 per request. A replay puts those messages in the request again, tags included.

Before replaying, the developer should strip hand-placed `cache_control` from the earlier messages and leave one on the last block. That keeps the request within 4 breakpoints and avoids the 400 error `thread_unsupported_request`.